**Q: I'm poking around the anthropics/knowledge-work-plugins repo and found a file called gotchas.md under proposal-builder. What is it for?**

It is a reference file for the proposal-builder skill in Anthropic's Small Business plugin, at `small-business/skills/proposal-builder/reference/gotchas.md`. It lists failure modes that lose money or lose the job. Its premise is stated at the top: "Proposals are binding documents — a mistake here has a dollar value attached." Each entry names a mistake, explains why it matters, and contrasts a bad approach with a good one. The mistakes include estimating a quantity from a photo, inventing a rate, leaving an assumption out of the customer's document, redesigning the owner's template and sending a proposal without explicit approval.